A standing forum to consult on contested governance decisions, and further out, support for representative community participation across the broader MCP organization: these are future goals in the Model Context Protocol (MCP) project, not functions to rely on today. The group that aspires to grow into them is the Governance Working Group, whose charter frames them as aspirations. Its present mission is stewarding governance processes and community values and serving as an advisory voice channel.